Claude's Google Workspace connectors (Gmail, Google Calendar, and Google Drive) require the user's explicit approval by default for each action that Claude takes on the user's behalf, unless the user is in Auto mode. Examples include sending, replying to, or forwarding an email in Gmail, and sharing, moving, or trashing a file in Google Drive. On Team and Enterprise plans, owners decide whether members can allow these actions to run without being asked each time.